# Code review: four fixes to a chart-reading zoom loop

The pull request gives Claude a zoom tool, a function that returns a magnified crop of an image region. It uses the Anthropic Python SDK's beta `tool_runner` and follows the Claude Cookbook zoom-tool recipe of November 22, 2025. In the code, `originals` are the full-resolution images, `views` are the resized copies sent to Claude, `handle_zoom()` does the cropping, `final` is the runner's last message, and `transcript` is the runner's message list.

**1. The crop comes from the wrong image.** The draft passes `views[image_index]` as the image to cut. Take the crop from the original and enlarge it to the model's image budget, so small elements receive enough visual tokens to be read:

```python
return handle_zoom(originals[image_index], views[image_index].size, x1, y1, x2, y2)
```

**2. The images are unlabeled.** With several images, Claude needs each one's index and pixel size to name its target and use the right coordinate space. Put a label before each image:

```python
content.append({"type": "text", "text": f"Image {i} ({view.width}x{view.height} pixels):"})
```

**3. The final message is always appended.** After the iteration budget runs out, the runner's transcript already holds the last assistant message and its tool results. Adding it again repeats the tool calls, and the API rejects the transcript. Guard the append:

```python
if not (transcript and transcript[-1]["role"] == "user"):
    transcript.append({"role": "assistant", "content": final.content})
```

**4. Only the last text block is returned.** A long reply can be split across several text blocks, and the answer is not always in the last of them. Collect them all:

```python
answer = "\n".join(block.text for block in final.content if block.type == "text")
```